# The three security profiles of Claude Desktop on 3P, key by key

Claude Desktop on third-party (3P) has three example security profiles, each a set of configuration keys for an administrator to adapt. Reading them side by side shows how the restrictions accumulate. A dash means that the profile does not set the key.

| Key | Standard | Restricted | Locked down |
| - | - | - | - |
| `deploymentOrganizationUuid` | `<your-org-uuid>` | `<your-org-uuid>` | – |
| `autoUpdaterEnforcementHours` | `24` | – | – |
| `isDesktopExtensionSignatureRequired` | `true` | – | – |
| `deploymentMode` | – | `3p` | `3p` |
| `disableDeploymentModeChooser` | – | `true` | `true` |
| `disableEssentialTelemetry` | – | – | `true` |
| `disableNonessentialTelemetry` | – | `true` | `true` |
| `disableNonessentialServices` | – | `true` | `true` |
| `disableAutoUpdates` | – | – | `true` |
| `isLocalDevMcpEnabled` | – | `false` | `false` |
| `isDesktopExtensionEnabled` | – | `false` | `false` |
| `disabledBuiltinTools` | – | – | `["WebSearch","WebFetch"]` |
| `allowedEgressHosts` | – | `["*.example.corp"]` | `[]` |
| `otlpEndpoint` | `<your-collector>` | `<your-collector>` | `<your-collector>` |

Only `otlpEndpoint`, which points at the organization's collector, appears in all three columns. The organization's UUID appears in Standard and Restricted but is absent from Locked down.

Locked down also sets five keys to `false` that neither other profile contains: `modelCatalogEnabled`, `skillCreationEnabled`, `userPluginMarketplacesEnabled`, `userPluginUploadsEnabled`, and `scheduledTasksEnabled`.

For workspace folders, Restricted and Locked down agree. Both give `allowedWorkspaceFolders` the value `[{"path":"~/Documents/Claude"},{"path":"~/Claude/Projects"}]`, and Standard leaves the key unset.

The egress key has a naming exception: on a Claude apps gateway, and before Claude Desktop 19.28495.0, it is written as `coworkEgressAllowedHosts`.